`require "anthropic"` loads the Claude API's Ruby SDK, and `Anthropic::Client.new` creates the client that exposes the tool runner, a beta helper that executes tools when Claude calls them. `client.beta.messages.tool_runner` receives the model, a token limit, tool instances and the messages. `runner.each_message` then yields Claude's messages, and the text is in blocks of class `Anthropic::Beta::BetaTextBlock`.

```ruby
require "anthropic"

client = Anthropic::Client.new

class GetWeatherInput < Anthropic::BaseModel
  required :location, String, doc: "The city and state, e.g. San Francisco, CA"
end

class GetWeather < Anthropic::BaseTool
  doc "Get the current weather in a given location"
  input_schema GetWeatherInput

  def call(input)
    JSON.generate({temperature: "20°C", condition: "Sunny"})
  end
end

class CalculateSumInput < Anthropic::BaseModel
  required :a, Integer, doc: "First number"
  required :b, Integer, doc: "Second number"
end

class CalculateSum < Anthropic::BaseTool
  doc "Add two numbers together"
  input_schema CalculateSumInput

  def call(input)
    (input.a + input.b).to_s
  end
end

runner = client.beta.messages.tool_runner(
  model: Anthropic::Model::CLAUDE_OPUS_5_6,
  max_tokens: 1024,
  tools: [GetWeather.new, CalculateSum.new],
  messages: [
    {role: "user", content: "What's the weather like in Paris? Also, what's 15 + 27?"}
  ]
)

runner.each_message do |message|
  message.content.each do |block|
    puts block.text if block.is_a?(Anthropic::Beta::BetaTextBlock)
  end
end
```